The `tool_addition` block announces a newly available tool mid-conversation on the Claude API, under beta `mid-conversation-tool-changes-2026-07-01`. It goes in an appended `role: "system"` message. It suits a large catalogue the model will mostly never use, and tools that connect later, such as an MCP server, a plugin or a permission granted mid-session. Such a tool stays out of `tools` until the turn it becomes available; it is then appended with `defer_loading: true` and announced. This keeps preserved thinking intact on models such as Claude Fable 5.2.